Async tools don't extend to every thread of a Claude Managed Agents (beta) session. The thread that evaluates an outcome is outside their reach, as is the thread that produces advice for another thread. While that advice is being obtained, the requesting thread keeps the status `running`, and a message may have to wait until it arrives. The model being consulted is called an advisor model.